**Q: Deleting a Skill through the C# beta client is safe, right? It refuses if any versions exist, so I treat that as a guard against accidents.**

That guard is gone. Version 12.44.0 (2026-08-27) of the Anthropic C# SDK changed `client.Beta.Skills.Delete()` so that it deletes the Skill together with all of its versions. Before that release, the call was refused while any version existed. If your code counted on the refusal to protect Skills that still have versions, add your own check before calling the method.

The return type changed in the same release: `client.Beta.Skills.Delete()` returns `BetaDeletedSkill`, where it used to return `SkillDeleteResponse`. Update any variable or method signature that names the old type.